**`client.beta.sessions` and its three nested resources**

`client.beta.sessions` is the Python and TypeScript entry point for sessions in Claude Managed Agents (beta). It has six methods of its own and three resources beneath it:

```
sessions            create / retrieve / update / list / delete / archive
sessions.events     list / send / stream
sessions.threads    list / retrieve / archive
sessions.resources  add / retrieve / update / list / delete
```

Two details break the usual pattern. Session resources use `add` where other resources use `create`, and threads have no `delete`.